In mid-July 2026, the lead engineer of a genealogy research assistant was drawing up a compatibility chart before settling on models. The candidates were Claude Sonnet 5 and Claude Fable 5, and one row was still blank: a preview-stage Claude Platform feature that the team wanted to evaluate.

That feature was Dreams, which has its own list of supported models, and both candidates were on it. On July 10, 2026, Dreams added support for Claude Fable 5 and Claude Sonnet 5, so the row got two check marks and did not force a choice between the models. The chart also needed a status note, because Dreams was a research preview at that date.

Support continued to be added by model: Claude Opus 5 joined on August 1, 2026, with Dreams still in research preview.